Not every organization has an account team at Anthropic, and those without one still need a way to get a whole-application user profile approved for Enterprise Frontier Safeguards (EFS) on Claude Platform. For them, https://claude.com/contact-sales leads to the Anthropic sales team, which is the contact in that case. Organizations that do have one bring both the initial approval request and any later follow-up to their Anthropic account team.